A museum's visitor-guide chatbot started returning 400 errors on the day a developer added one line asking the API to cache the conversation for her. The prompt already had hand-placed markers on the gallery map, the exhibit catalogue and other blocks, and she wonders whether the two styles can be mixed at all.

They can. On the Claude API, automatic caching (a top-level `cache_control` field) works together with explicit `cache_control` markers on content blocks in one request. Two combinations return a 400:

1. Explicit markers already fill all 4 breakpoint slots. The automatic breakpoint needs a slot, so at most three explicit markers can accompany it.
2. An explicit marker sits on the last block with a TTL (cache lifetime) that differs from the top-level field's TTL.

She should count her markers first and drop one if there are four, then compare the TTL on any last-block marker with the top-level value.